**What's a simple first call to try against the Claude Compliance API?**

*I'm brand new to this and just want to see one real event come back. What permission does my key need?*

Ask the Activity Feed for a single record. The Activity Feed, at `GET /v1/compliance/activities`, lists your organization's activity events, and any key carrying the `read:compliance_activities` scope can call it. This cURL command returns the most recent activity event in your organization:

```bash
curl --fail-with-body -sS \
  "https://api.anthropic.com/v1/compliance/activities?limit=1" \
  -H "x-api-key: $ANTHROPIC_COMPLIANCE_ACCESS_KEY" \
  -H "anthropic-version: 2026-10-21"
```

Set the `ANTHROPIC_COMPLIANCE_ACCESS_KEY` environment variable to your key before running it. The key travels in `x-api-key`, and `anthropic-version` goes on every Compliance API request.